**What kind of key does Claude CMEK call for in the Google Cloud console?**

Symmetric encryption and decryption is the job of the Cloud KMS key behind Claude's customer-managed encryption keys (CMEK), so **Purpose** is set to Symmetric encrypt/decrypt and **Algorithm** to Google symmetric key. For **Key material** the choice is Generated key, and for **Protection level** it is HSM. The key sits in a key ring, which can be new or already in place. All four options are selected after clicking **Create key** in the Google Cloud console.